**Worked example: a senior PM request in job-post-builder**

A user of the job-post-builder skill, part of Anthropic's small-business plugin, writes: "we need to hire a senior PM, fully remote, USD 160–180k". The user has a 3-section job post on file and, in Phase 1 of the skill's workflow, picks DocuSign delivery. The skill's `gotchas.md` file directs Claude as follows.

*The opening reply.* Role title, location and compensation are already in the message, so asking for them again would be the error. Claude is to extract all three, confirm them in a single sentence, and ask about nothing except what is genuinely missing. This follows the skill's requirement of "one focused clarifying question rather than a long form"; the file adds that redundant questions break trust and slow the workflow.

*The draft.* Producing a 7-section post from the reference file `job-post-structure.md` without asking would be wrong. Claude should instead compare the user's format with that reference, note the missing sections, and put one question, on this model: "Your existing JD has X and Y — want me to add Z, or keep your current format?" The user's format counts as the source of truth, since overriding it silently may clash with internal HR or legal standards that the user never brought up.

*The handoff to DocuSign.* The message named no candidate. Because DocuSign delivery was chosen, Claude needs the candidate's full name and email address before Phase 6, the DocuSign flow in Chrome, and should collect them in Phase 1 or at the end of Phase 5. It is never to start the browser flow with either one missing. Asking "What's the candidate's email address?" with DocuSign already open would, by the file's account, disrupt the automation state and confuse the user.